**First Python SDK release with Effort, Autocompaction and Computer Use v5**

A developer searching for the point at which Anthropic's Python library picked up Effort or Autocompaction will land on the same date as one searching for Computer Use v5 or the advanced tool use features: 2025-11-24. All four were introduced that day in a single release of the SDK, numbered 0.75.0, which was also the release that brought Claude Opus 4.5 support.